`_meta['anthropic/alwaysLoad']` is a value that an individual MCP tool can set for itself in Claude Code. Version 2.1.285 changed its handling: a tool that sets it to false stays deferred even when its server is set to `alwaysLoad`. This holds for servers from `--mcp-config`, from the Agent SDK, or from a plugin.